All 24 county-level jurisdictions in Maryland, plus more than 100 municipalities that hold independent planning authority, have their zoning ordinances available in full text on one state platform. Claude reaches that material through read-only MCP tools that include `search_zoning_text`, `read_zoning_section`, `list_zoning_sections`, `list_zoning_jurisdictions`, and `lookup_zoning_and_context`. The tools and the ordinance text belong to Maryland Community Compass, the State of Maryland's free neighborhood development platform.